**Our agent answers questions about current events, and we have to host it with Claude Managed Agents on Amazon Bedrock. What AWS piece gives it search?**

AWS's Web Search Tool, which the agent reaches through Amazon Bedrock AgentCore Gateway. You need that route because the built-in `web_search` tool from the agent toolset is not available on Amazon Bedrock, where Claude Managed Agents is in beta for all models.

Plan for one more gap while you design the agent. The built-in `web_fetch` tool, which fetches content from a URL, is also unavailable on Bedrock, and the AgentCore Gateway option is given for web search specifically. Neither restriction is noted for the Claude API or Claude Platform on AWS.